A first-year English teacher has tomorrow's lesson in hand but feels shaky about the moments that will make or break it. He would like help thinking those through the night before.

Claude for Teachers has a teaching skill for this, called Lesson preparation. With it, Claude helps a teacher plan for the key moments of an upcoming lesson, with the stated aim that the teacher is prepared and confident. Anthropic announced Lesson preparation on August 28, 2026 as one of two new teaching skills for back-to-school. The other is Check for understanding. Both were co-developed with Learning Commons. The teacher can reach Claude for Teachers as a verified U.S. K-12 educator or through a school or district that has been set up on it.